**How to tell that a newly added ECDSA key works for Claude Desktop SSH**

A login that completes without your account's password is the sign of a working key. This test applies after you have created an ECDSA key, loaded it into the SSH agent, and added it to a server previously reached with a DSA key from Claude Desktop. To perform it, run `ssh <host>` in a terminal (PowerShell on Windows). If the command that added the key included a port, repeat that port:

```bash
ssh -p <port> <host>
```